**Delete source is permanent**

**Delete source**, an option on a marketplace in Claude **Organization settings** (Team and Enterprise plans), permanently deletes every plugin in that marketplace for every member. A marketplace is a repository or catalog that the organization's plugins come from. Because of that effect, an Owner shouldn't use **Delete source** to pull a broken synced plugin for the duration of a fix. Setting the plugin's availability to **Not available** hides it in the meantime.